**Four references for MCP tunnels in Claude Enterprise**

An MCP tunnel in Claude Enterprise connects Claude to MCP servers at internal addresses. An organization runs a tunnel stack, which includes a proxy and a tunnel client, on its own clusters or hosts. A route maps a short name to a server's internal URL, and an Owner or Primary Owner adds a custom connector in claude.ai for each server. Four reference pages support this work, and each answers a different kind of question.

**Configuration** covers the proxy settings and the chart values. Adding a route touches both: every route shares the proxy settings, such as `upstream.tls.include_system_cas` and `upstream.allowed_ips`, and deployments that use Helm, Argo CD or `kubectl apply` place them under `gateway.config` in the chart values.

**Network requirements** deals with connectivity. Its three subjects are hostnames, ports and forward proxy settings.

**Limits and credentials** gives credential lifetimes and maximums. One ceiling matters whenever a server is added: a tunnel client with more than 100 routes can't connect, and all of its routes stop working.

**Security model** sets out what a tunnel protects and what remains. The question is practical, because a route exposes each path on its internal host and port to Claude and to any process that can reach the proxy.

The four titles divide the work by subject. Setting names and values belong to Configuration, network details to Network requirements, durations and ceilings to Limits and credentials, and the extent of the tunnel's protection to Security model.